**Q: My understanding is that Eve Legal is meant to do the casework itself, where older legal software mostly kept track of it. Is that a fair reading?**

Yes, that matches how the company is described. Anthropic's case study on Eve Legal says software previously built for the plaintiff-law industry typically focused on tracking labor instead of taking it on. Jay Madheswaran, Eve's CEO and Co-Founder, said Eve was started to take on the heavy manual labor that the legal profession entails. "We went all-in on AI from the start," he said. In his account, the question for attorneys stops being how to work with AI on a task and becomes, "What work do I need to approve that Eve has already done for me?"